**Our Claude Desktop traffic to Bedrock Mantle goes through a proxy we run ourselves. Anything to watch for? We mostly use Manual mode.**

Yes: configure the proxy to pass each request through unchanged. In Claude Desktop 19.39161.1 or later, a Claude tab session in Manual mode asks the inference provider to review Claude's shell commands and the sub-agents it starts. If your proxy refuses requests that ask for this review, turns in the Claude tab can fail.

You can't avoid this by changing app configuration, because no Claude Desktop setting turns the review off, and it applies even where `autoModeEnabled` is `false`. On earlier models (the Claude 3 models including 3.5 and 3.7, Claude Opus 4 and 4.1, and Claude Sonnet 4 and 4.5), the main conversation doesn't ask for the review.